A request to the beta Claude Messages API may try to continue a paused response by sending that response's token in `resumption.token`, and the server may be temporarily unable to check it. Nothing about the token is lost in this case: it remains usable, and repeating the identical request is the fix. The API signals the situation with HTTP status 529 and the value `resumption_token_check_unavailable` in the `error.details.error_code` field of the response body.